# Calculation: two overlapping threads, two values of `active_seconds`

Suppose a multiagent session in Claude Managed Agents (beta) runs two threads. Thread A is active from second 0 to second 100. Thread B is active from second 60 to second 160. For 40 seconds, from 60 to 100, both are running at once.

**Step 1: `usage.active_seconds`.** This field measures the cumulative time during which the session had at least one thread running, and overlapping activity from concurrent threads counts once. Something was running continuously from 0 to 160, which gives 160 seconds.

**Step 2: `stats.active_seconds`.** The session's `stats` object has a field with the same name and a different rule: it sums each thread's own active time. Thread A contributes 100 and thread B contributes 100, which gives 200 seconds.

**Step 3: pick the figure for cost.** The session's runtime cost is priced on the `usage` value, here 160. Using the `stats` value of 200 would count the shared 40 seconds twice.

**Step 4: look at the threads themselves.** The session viewer in the Claude Console, open to Developers and Admins only, has a zoomable timeline minimap of activity over time with one lane for each thread. Selecting a lane switches the view to that thread. In the Inspector side panel, the Threads tab lists the status, context size, and cost of every thread, and selecting a thread there reveals details such as its agent, model, context usage, and cost.

Real values can be fractional, for example `342.5`, so parse the field as a decimal number.